**Q: Can someone show me the Python call that makes a Managed Agents session pick up skills from my repo?**

Create a session that mounts the repository. With the Python SDK for Claude Managed Agents (beta), pass a `github_repository` entry in `resources`. Here `client` is an `anthropic.Anthropic()` instance, and `agent` and `environment` were created earlier:

```python
session = client.beta.sessions.create(
    agent=agent.id,
    environment_id=environment.id,
    resources=[
        {
            "type": "github_repository",
            "url": "https://github.com/org/repo",
            "mount_path": "/workspace/repo",
            "authorization_token": "ghp_your_github_token",
        },
    ],
)
```

The request names no skills. The platform scans the root `.claude/skills` directory at session start and makes what it finds available. The session must run in a cloud sandbox, and the agent's `read` tool must be enabled, as it is by default.